# Sending events to a Managed Agents session

In Claude Managed Agents, a beta part of the Claude API, a client talks to a session by sending it events. The call for this is Send Events: `POST /v1/sessions/{session_id}/events`. The `session_id` string in the path selects the session, and the body holds an array named `events`.

Seven kinds of event can go in that array:

1. a user message (`user.message`)
2. an interrupt (`user.interrupt`)
3. a tool confirmation (`user.tool_confirmation`)
4. a custom tool result (`user.custom_tool_result`)
5. an outcome definition (`user.define_outcome`)
6. an agent-toolset tool result (`user.tool_result`)
7. a system message

The fifth kind states an outcome that the agent should work toward, and the agent starts working on receipt. Its echo in the response includes an `outcome_id`, generated by the server, which later `span.outcome_evaluation_*` events refer to.

Three headers are optional on this endpoint: `anthropic-version`, `anthropic-beta` (an array of beta names) and `anthropic-workspace-id`. This curl request uses the first two and sends one user message:

```bash
curl https://api.anthropic.com/v1/sessions/$SESSION_ID/events \
    -H 'Content-Type: application/json' \
    -H 'anthropic-version: 2026-10-21' \
    -H 'anthropic-beta: managed-agents-2026-04-01' \
    -H "Authorization: Bearer $ANTHROPIC_API_KEY" \
    -d '{
          "events": [
            {
              "type": "user.message",
              "content": [
                {"type": "text", "text": "Where is my order #1234?"}
              ]
            }
          ]
        }'
```

The response is a `BetaManagedAgentsSendSessionEvents` object. Its `data` field, which is optional, is an array of the events that were successfully sent to the session.